Permission policies in the Enterprise Admin Console let admins turn on Claude.ai data import for one group at a time in Claude Desktop on 3P, the desktop app that runs inference through a third-party provider. This is the rollout by group option for a move from Claude Enterprise. When a user belongs to several groups, only the highest-ranked policy that sets Claude.ai data import applies to that user.